**Planning memo: what share of the organization's Claude limits does each workspace hold?**

Before two more teams get workspaces, we want each existing override expressed as a percentage of the organization's limit. Claude Platform's Rate Limits API supplies the inputs, using Admin API credentials.

**Which workspaces to cover.** Collect IDs from the List Workspaces endpoint, or copy them from the Claude Console at `platform.claude.com/settings/workspaces`. List Workspaces skips the default workspace unless the request has `include_default=true`, so set that flag to get a full inventory.

**Where the numbers come from.** One call per workspace to `/v1/organizations/workspaces/{workspace_id}/rate_limits` is sufficient. Each limiter in the default response has `value`, the workspace's override, and `org_limit`, the organization-level figure for the same limiter. The share is `value` divided by `org_limit`.

**Illustration from a sample response.**

| Group | Limiter | `value` | `org_limit` | Share |
|---|---|---|---|---|
| Claude Opus 5.5 | `requests_per_minute` | 1000 | 4000 | 25% |
| Claude Opus 5.5 | `input_tokens_per_minute` | 500000 | 10000000 | 5% |
| Claude Opus 4.x | `requests_per_minute` | 1000 | 4000 | 25% |
| Claude Opus 4.x | `input_tokens_per_minute` | 500000 | 10000000 | 5% |

**Two cases with no ratio to compute.** First, neither group lists `output_tokens_per_minute`. The workspace has no override for it and inherits the organization's value, so the report should say "inherited". Second, `org_limit` is `null` when the organization has no configured limit for that limiter type. There is no denominator in that case, so the report should print the override alone.